The RTMS quickstart in the Zoom plugin for Claude, a partner-built plugin in Anthropic's knowledge-work-plugins repository, lists four prerequisites for Zoom Realtime Media Streams (RTMS). A developer needs Node.js 20.3.0 or later, with 24 LTS recommended, a configured webhook endpoint, a server that handles WebSocket connections, and a suitable Zoom app. The app type follows the product: a General App covers meetings and webinars, a Video SDK App covers Video SDK, and Zoom Contact Center Voice calls for an approved Contact Center / RTMS integration.